Rafael is trimming Claude Code's model menu for a robotics startup on Amazon Bedrock. He pinned Sonnet and Haiku but not Opus, and he doesn't want the shorter menu to stop Claude Code from switching models when it needs to.

In the `options` field of the `modelPicker` managed setting, pinned models are listed by alias, such as `opus` or `sonnet`, and other models by the provider's model ID. To keep automatic model fallback working, the list also needs the provider's IDs for the fallback versions: for example, 4.8, 5, and 5.5 when Opus isn't pinned, and 5 and 5.5 when Sonnet isn't pinned.

```json
{
  "modelPicker": {
    "replaceBuiltInOptions": true,
    "options": [
      { "model": "sonnet" },
      { "model": "haiku" },
      { "model": "us.anthropic.claude-opus-4-8" }
    ]
  }
}
```

This starting list covers Opus 4.8. Rafael completes it with Bedrock's IDs for Opus 5 and Opus 5.5.